Consider a workload on Claude Opus 5 or Claude Opus 5.5 that sends `speed: "fast"` and is headed for Claude Opus 5.6 somewhere that model lacks fast mode. Leaving the request unchanged leads to an error. If standard speed is acceptable, remove `speed` and proceed with Claude Opus 5.6. The alternative is to choose a different model for the request, and the one to use is Claude Opus 5.5.